**Q: I'm new to UX vocabulary. When Claude Academy says to check "Clarity & Mental Model" on something AI built, what am I supposed to look at?**

Look at whether the output uses language and patterns that its intended user would recognize. In the lesson "Discernment for user experience" from the course "AI Fluency for Builders", the exercise is a clinic wait time app, so the question is posed about a clinic admin: would that person recognize the wording and the patterns on screen? The standard is the user's familiarity, so read the interface from the admin's position. Clarity & Mental Model is one of four criteria, alongside Information Hierarchy, Accessibility, and Feedback & Error Handling.